A warehouse coordinator's Asana tasks have extra columns that her team defined, such as a dropdown for carrier and a number for pallet count. She needs to fill them in from a script, and sometimes to blank one out.

These are custom fields. The asana-api skill's reference in Anthropic's claude-tag-plugins repository says that their values are set with `PUT /tasks/{gid}`, using `data.custom_fields` in this shape:

```json
{"data": {"custom_fields": {"{field_gid}": value}}}
```

The key is the field's gid, its string identifier. The `value` is a string or number, an enum option's `gid`, or `null` to clear the field. So the pallet count goes in as a number, while the carrier dropdown takes the gid of the chosen option. She finds the available choices with `GET /custom_fields/{custom_field_gid}`, which returns the field including its `enum_options`.